An author who wants to record a Claude Code plugin's name, version, description and author puts them in a small JSON file, for example `{"name": "svg-splitter-review", "version": "0.1.0", "description": "Reviews the SVG Splitter repo", "author": {"name": "Lewis Menelaws"}}`. A plugin can do without this file, because Claude Code locates its components from the directory layout either way. The file is called the manifest, and its path inside the plugin folder is `.claude-plugin/plugin.json`.